**Arranging payment for Claude API use**

The person who handles payments at an organization building with the Claude API needs to know where billing gets configured. It happens in the product that the organization's developers already use to create API keys and to experiment with Claude on the Workbench. That product is the Claude Console, which an organization reaches by creating an account on it.